**Planning an agent with a browser use toolset plus custom tools that stream unbuffered. I'll just send the `fine-grained-tool-streaming-2025-05-14` beta header, right?**

That request would fail. The Claude API rejects any request that sends this header together with a browser use toolset entry, and the same holds for a computer use toolset entry. You can still have fine-grained tool streaming, meaning tool input delivered without server-side buffering or validation, on your own tools. Leave the header off, set `eager_input_streaming` to `true` on each user-defined tool that needs it, and enable streaming on the request. The per-tool field is the replacement for the header. Those tools may deliver partial or invalid JSON, so guard the parse.